When an application on Claude 4 or a later model has several independent operations to perform, a developer can nudge Claude toward requesting them all in the same response. One sentence in the system prompt serves this purpose: "For maximum efficiency, whenever you need to perform multiple independent operations, invoke all relevant tools simultaneously rather than sequentially." The behavior it encourages is known in the Claude API as parallel tool use.